**Q: Our notes are scattered: some PDFs, some behind a FHIR connector. Must I convert them all to one format before using clinical-note-extract?**

No. The clinical-note-extract skill in anthropics/healthcare accepts pasted text, file paths, a directory, PDFs, a FHIR connector or a database query. It tells Claude to resolve each note to plain text with whatever tools it has, then call the saved workflow with one `{id, text}` per note:

```
Workflow({
  scriptPath: "<this skill dir>/workflows/extract-batch.js",
  args: {
    notes:  [{id, text}, ...],     // one or many
    schema: <the schema from step 1>,
    rules:  <Read references/rules.md verbatim>
  }
})
```

Here `schema` is the set of fields defined in the first step, and `rules` is the verbatim content of `references/rules.md`. The workflow's input contract is the only strict piece.